**Kubernetes prerequisites for the Claude Enterprise MCP tunnel stack**

The Claude Enterprise MCP tunnel stack, when deployed to Kubernetes, needs the following cluster capacity and tools:

- A cluster with room for three pods, each requesting 1 CPU and 1 GiB of memory. Two pods run, and a rollout adds one more.
- `kubectl`
- Helm 3.19 or later
- cosign 3 or later
- OpenSSL 3

Each of those pods runs the tunnel client and the proxy.